**Worked example: a GitLab team using Claude Code plugins**

A team keeps its Claude Code plugin marketplace in a repository on `gitlab.com`, nested inside a subgroup. A colleague has just published a new plugin there, and Dana wants to install it. She runs Claude Code 2.1.232 (August 13, 2026).

**The marketplace URL.** That release added GitLab support to plugin marketplaces. Bare `gitlab.com` repo URLs, nested subgroups included, began cloning the way `github.com` URLs do, so the team's repository address works in bare form. If the clone fails on authentication, the hint names the actual git host.

**The install.** Dana types the command, substituting the real plugin and marketplace names:

```
/plugin install plugin@marketplace
```

She skips any manual marketplace update, because 2.1.232 made this command refresh the marketplace first. The newly published plugin installs.

**Her tokens.** The release added secret redaction for the GitLab token families `glrt-`, `gloas-`, `glptt-`, `glagent-`, `glimt-`, `glsoat-`, `glcbt-`, `glft-` and `glffct-`, along with full redaction of routable `glpat-` and `gldt-` tokens. The config store of the `glab` CLI received the same sandbox and credential-path protection as that of `gh`.

**Shipping her change.** Later she runs `/commit-push-pr`, and a git command carrying `--amend` is not approved automatically. This behavior came one release entry earlier, in Claude Code 2.1.229 (August 12, 2026), which stopped auto-approving git and gh commands with dangerous flags such as `--force`, `--amend` and `--no-verify` under that command.